**I keep telling teammates "open this session and scroll until you see the bad tool call." Is there a way to link to the exact event?**

There is. For Claude Managed Agents (beta), take the session's URL in the Claude Console and add this query string, replacing the placeholder with the event's ID:

```
?event={event_id}
```

The link opens the session viewer, the Console's interface for inspecting a session, positioned at that event. It works well in a bug report or a chat message. Keep in mind that the viewer is limited to Developers and Admins, so the recipient needs one of those roles.